**An email-reading tool and hidden instructions aimed at Claude**

Consider a client tool that reads inbound email for an application on the Claude API. Whoever wrote an email controls its text and might embed instructions meant to steer Claude somewhere else. The same risk comes with webpages, user uploads and responses from third-party APIs, so all of them should be handled as untrusted. Return such content inside `tool_result` blocks, and keep it out of `system` prompts and plain user `text` blocks. The name for this threat is indirect prompt injection.